**A full checkout on every session despite a warm clone**

Some Claude Code self-hosted runners perform a complete working-tree checkout at the start of each cloud session, where a near-instant reset might be expected. The download is still saved, because the runner fetches into the clone it already has. What's missing is the index, removed when the runner sanitizes `.git/` ahead of each session while preserving the object store and shallow state. Submodule pre-warms are also unsupported in this configuration. The flag responsible is `--use-anthropic-git-proxy`. Self-hosted environments are available in public beta to Team and Enterprise plans.